**Create with Claude**, the option in claude.ai and the Claude desktop app where Claude assembles a plugin for you, begins with a description of what the plugin is for. Tell Claude the job the plugin should help with, using the same words you would use to explain it to a colleague. Cover three points: the task itself, when it comes up, and what a good result looks like. A plugin is a package of skills, commands, and connectors.